Company research, image search and a cited web research report are the three uses that the Claude marketplace listing recommends for Parallel Search. The underlying abilities the listing names are running web searches, reading particular pages and placing sources side by side for comparison, all available by adding the Parallel Search plugin to Claude.